On his first day leading a two-person web agency's tooling, Owen has added an AI code reviewer to Claude Code and is unsure how to get signed in. He also has to prepare the agency's automated builds to use it.

Setup for the Optibot Code Review plugin happens through two plain requests to Claude:

```
log in to optibot
create an optibot API key for CI
```

There are two because Optibot supports two ways of authenticating. Interactive login uses OAuth and suits Owen at his own machine, so he says "log in to optibot". API keys serve headless environments such as GitHub Actions, where no person is present to sign in. For the agency's continuous integration (CI) builds, Owen says "create an optibot API key for CI". He then requests reviews the same way, for example "review my changes with optibot".